A missing comma in a settings file that turns the sandbox on is the kind of mistake that could hide the sandbox's limits. As of 2027-01-05, such a mistake kept a session from starting, and the user had to repair the file named in the notice. This applied to Code sessions in Claude Desktop, from v20.24353.0.